# Sizing a move from Amazon Bedrock to Claude Platform on AWS

On Amazon Bedrock, AWS operates the inference stack. On Claude Platform on AWS, Anthropic does. The effort of moving between them depends on which of the two Bedrock integrations you use, and your current base URL tells you which.

| Integration | Base URL | API format | Streaming |
| --- | --- | --- | --- |
| `bedrock-mantle` | `bedrock-mantle.{region}.api.aws` | Messages API at `/anthropic/v1/messages` | SSE |
| `bedrock-runtime` | `bedrock-runtime.{region}.amazonaws.com` | Converse / InvokeModel | AWS EventStream |
| Claude Platform on AWS | `aws-external-anthropic.{region}.api.aws` | Claude API (`/v1/{endpoint}`) | SSE |

**If you call `bedrock-mantle`, plan the smaller migration.** Request bodies already follow the Messages API. You update the base URL, the SigV4 service name and the model IDs, then add the `anthropic-workspace-id` header. Streaming stays on server-sent events (SSE), the format the Claude API uses.

**If you call InvokeModel or Converse on `bedrock-runtime`, plan the larger one.** On top of those edits, request and response shapes must be rewritten for the Messages API, and streams arrive as SSE instead of AWS EventStream.

**In both cases**, SigV4 request signing remains supported. The full list of areas to audit is signing context, base URL, API format, model IDs, SDK client and package, streaming format, request headers and region availability.

Two account-level points also shape the plan. Claude Platform on AWS is offered in all AWS commercial regions. It also provisions a new Anthropic organization when you sign up, something Bedrock never required, and an Anthropic organization you already have can't be converted into one.